# Exercise: trace four failures through a Claude SDK `catch` block

A nightly TypeScript job calls the Claude API with `@anthropic-ai/sdk`. Read its handler, then name the line that prints in each scenario.

```typescript
import Anthropic from "@anthropic-ai/sdk";

const client = new Anthropic();

try {
  await client.messages.create({
    model: "claude-opus-5-6",
    max_tokens: 16000,
    messages: [{ role: "user", content: "Summarize today's tickets." }],
  });
} catch (error) {
  if (error instanceof Anthropic.BadRequestError) {
    console.error("A:", error.message);
  } else if (error instanceof Anthropic.AuthenticationError) {
    console.error("B");
  } else if (error instanceof Anthropic.RateLimitError) {
    console.error("C");
  } else if (error instanceof Anthropic.APIError) {
    console.error(`D ${error.status}:`, error.message);
  }
}
```

**Scenarios**

1. The API key is invalid.
2. The job is rate limited.
3. The API rejects the call as a bad request.
4. The API returns an error that fits none of the three specific classes.

**Answers**

1. B prints, since `Anthropic.AuthenticationError` stands for an invalid API key.
2. C prints. `Anthropic.RateLimitError` means the request hit a rate limit, and the appropriate response is to retry later.
3. A prints along with `error.message`, which gives the details that `Anthropic.BadRequestError` carries.
4. D prints. `Anthropic.APIError` is the parent of all these classes and has a typed `status` field, which suits it to the final branch.

**Variation.** Move the `Anthropic.APIError` test to the top. Now all four scenarios print D, because an instance of a subclass also passes the `instanceof` test for its base class. The checks therefore run from most specific to least specific.

**A wrong answer to avoid.** Replacing branch C with `error.message.includes("rate")` is string matching, which should never be used to classify errors. The typed classes, all reachable from the default `Anthropic` import, exist for that job.